**What does a Claude plugin add if we already have skills and connectors?**

Packaging and distribution. A plugin is an installable bundle of skills (task instructions for Claude) plus connectors (access to your tools and data), and it can be distributed to specific teams or to your whole organization. Take a finance team member who asks Claude to reconcile the December cash account. With the Finance plugin installed, Claude loads the reconciliation skill, which has step-by-step instructions for matching the GL to the bank. The data-warehouse connector retrieves the trial balance and transactions. Claude compares them, flags discrepancies and writes the workpaper back. In that single request, the connector feeds the data, the skill directs Claude, and the plugin delivers both.